**Q: Since the EFS bucket lives in our own Google Cloud account, I figure the data stays until we clean it up ourselves. Right?**

Sealed Safety Data doesn't stay indefinitely. With customer-owned storage in Enterprise Frontier Safeguards (EFS, in beta), a workspace's Sealed Safety Data is kept in your Google Cloud Storage bucket, and that bucket has its own lifecycle rules for it.

Removal happens in two stages. Once an object of Sealed Safety Data is 28 days old, the lifecycle rules delete it. They then remove it permanently at least one day later. The 28-day age is counted per object, and "at least a day" is a minimum for the second stage, so permanent removal can come later than that.